Claude artifacts support MCP and persistent storage, according to an update that Anthropic dated October 21, 2025. The update reads "Artifacts now support MCP and persistent storage." Anthropic attached it to its June 25, 2025 announcement of AI-powered artifacts. Artifacts are shareable apps, tools and games that a user creates by describing an idea to Claude.